16,384 bytes is the combined ceiling for all request header names and values on an Anthropic OpenTelemetry destination. Within that total, there can be up to 20 headers. A single value may run to 4,096 characters of printable ASCII, with no leading or trailing space, and a single name to 128 characters. Letter case alone is not enough to tell two names apart. These limits apply to `headers_wo`, an argument of the Anthropic Terraform provider's `anthropic_beta_telemetry_destination` resource.